Every week, five developers at a game studio type nearly the same instructions to Claude Code for the same recurring chore, and each person's wording differs a little. The tech lead, Wen, wants one shared version.

Anthropic's AI-native SDLC playbook (August 2026) advises turning repeated jobs into subagents. A subagent runs inside a single Claude Code session as a scoped helper with its own context window and tool limits. Subagents are defined in markdown files in `.claude/agents/`, and each definition carries a name, a description of when to use it, and the tools it may touch. The frontmatter of the playbook's example, `.claude/agents/verifier.md`, shows the shape:

```
---
name: verifier
description: Runs the app and checks the change works before the session
  reports done
tools: Bash, Read
---
```

The playbook then says to check the definitions into git so the whole team shares them.